While building an internal dashboard for a retail chain, Luis wants a detail page for each outside login provider that the company's Anthropic organization trusts. Before designing the page he needs to know what kind of object comes back when he fetches one provider.

The Claude API's beta Get Federation Issuer endpoint, `GET /v1/organizations/federation_issuers/{federation_issuer_id}`, returns a `BetaFederationIssuer` object. That object represents a registered external OIDC identity provider, so one response maps to one detail page. A trimmed response looks like this:

```json
{
  "id": "fdis_01SDCCSbTxrXDpWc1phhtcfK",
  "issuer_url": "https://token.actions.githubusercontent.com",
  "name": "github-actions",
  "type": "federation_issuer"
}
```

Luis's backend passes the issuer's `fdis_...` ID in the path. It authenticates with an OAuth access token holding the `org:admin` scope, because the endpoint does not accept Admin API keys.